**Are thinking block failures on the Claude API server-side errors?**

*I've been filing these under "Anthropic outage" in our alerts. A teammate says they're our fault. Who is right?*

Your teammate is. These thinking errors are all 400 `invalid_request_error` responses, and each one is fixed by changing the request:

- a modified thinking block
- an invalid or missing signature
- a thinking block in a `user` message
- `cache_control` on a thinking block
- a request that ends with thinking
- adaptive thinking on a model that doesn't support it
- `budget_tokens` sent with adaptive thinking
- a `display` value that isn't accepted

Because the status and type are identical across the list, log the message text too. It tells you which of these cases you hit.